**Q: When the agent run fails, my TypeScript script crashes before it reaches the rewind code. That's precisely when I want to rewind!**

Wrap the message loop in try/catch. In the TypeScript Claude Agent SDK, a single-shot `query()` throws after it yields an error result, so an unguarded loop never gets to your rewind step. Here `response` is what `query()` returned, with file checkpointing and `replay-user-messages` set:

```typescript
try {
  for await (const message of response) {
    if (message.type === "user" && message.uuid && !checkpointId) {
      checkpointId = message.uuid;
    }
    if ("session_id" in message && !sessionId) {
      sessionId = message.session_id;
    }
  }
} catch (error) {
  console.error(`Session ended with an error: ${error}`);
}
```

If the failure was an error result, the loop already captured both IDs. Connection or process failures yield no result message, so check `checkpointId && sessionId` before rewinding.